**Our app is maxing out its message rate limit. Will `count_tokens` calls get throttled along with it?**

They are tracked separately. On the Claude API, token counting and message creation each have their own rate limits, and the two are independent. Heavy message traffic doesn't reduce how many counting requests you can make, and heavy counting doesn't reduce what's left for creating messages.

Token counting can still be limited on its own terms. Its cap depends on your usage tier: 5,000 requests per minute on Start, 10,000 on Build and 20,000 on Scale. If you keep a client-side limiter, give each endpoint its own counter instead of one shared budget.